To retire a Kubernetes-hosted tunnel along with its stored credentials, an operator works in the cluster, then in the Claude Console, then in the cluster again. This applies to Claude Platform MCP tunnels, a research preview feature, installed with Helm. The running stack goes away with `helm uninstall mcp-tunnel -n mcp-tunnel`. The tunnel itself is archived next, from the Console's **MCP tunnels** list. Remaining credentials are cleared last with `kubectl -n mcp-tunnel delete secret mcp-tunnel mcp-tunnel-token mcp-tunnel-cert --ignore-not-found`. Together these actions make up the decommissioning procedure for a Helm deployment.